To stay signed in to familiar sites when Claude Cowork's built-in browser first opens in Claude Desktop, a user can bring saved logins over from a supported browser in a single step. The choice is made per site, and three categories start out unchecked: banking, email and single sign-on. Logins brought over become available to Claude in later Cowork sessions on that computer. The offer reads "Stay signed in to your sites by importing cookies from your browser," and the control that starts the process is the "Import cookies" button.